**Can I just set `speed` to `"fast"` on a Claude token count request, or is there a catch?**

There is one catch, and it depends on the model. The Claude API's `POST /v1/messages/count_tokens` endpoint has an optional `speed` parameter that sets the inference speed mode for the request. It accepts `"standard"`, `"fast"`, or null. The `"fast"` value enables high output-tokens-per-second inference.

```json
{"speed": "fast"}
```

That field goes in the request body with `messages` and `model`. Some models require the `fast-mode-2026-02-01` beta header when `speed` is `"fast"`, so find out whether your model is one of them and send that header if it is.